Zoom Canvas, as listed on the Claude marketplace, comes with a set of named tools, and several of them concern files. Those file tools include the following five:

```
canvas_create_file
canvas_delete_file
canvas_file_search
canvas_get_file_metadata
canvas_list_all_file_children
```

Apart from these, the Zoom Canvas listing also includes a tool called `canvas_get_spec`. All six tool names share the `canvas_` prefix.